**Q: I assumed permission changes made from my Python Agent SDK code always apply to the current session only. Can I aim them somewhere else?**

You can. `PermissionUpdate`, the dataclass for updating permissions programmatically, has a `destination` field that says where to apply the update. It accepts `"userSettings"`, `"projectSettings"`, `"localSettings"` or `"session"`, and it defaults to `None`.

```python
PermissionUpdate(type="setMode", mode="acceptEdits", destination="session")
```

Some updates outlast the session. Bash permission prompts can include a suggested update with the `localSettings` destination in the `suggestions` field of the context passed to your `can_use_tool` callback. Returning that suggestion in `updated_permissions` writes the rule to `.claude/settings.local.json`, where it persists across sessions. When the context's `auto_mode_unchecked` is `True` (Python Agent SDK 0.2.194 or later), Claude Code drops any `updated_permissions` you return.